**Is there a working example repo for Zoom WebSockets that I can read?**

One is named in the `setup-zoom-websockets` skill of the Zoom plugin for Claude: the GitHub repository `just-zoomit/zoom-websockets`, at https://github.com/just-zoomit/zoom-websockets. The skill lists it under its "Official / Community" sample repositories as a Node.js project and describes it as a "WebSocket sample with S2S OAuth". S2S OAuth means Server-to-Server OAuth, the Zoom Marketplace app type that provides an Account ID, Client ID and Client Secret. That app type is also what the skill lists as a prerequisite for Zoom WebSockets, so the sample uses the same authentication model as the skill's own setup steps.